**Q: I assumed Claude's automatic pull request reviews only ran on github.com. Are we out of luck on GitHub Enterprise Server?**

That assumption is wrong. Code Review, the Claude Code feature that reviews pull requests automatically, supports GitHub Enterprise Server (GHES) and delivers the same automated PR reviews that github.com repositories get. GHES support is available on Team and Enterprise plans. Once an Owner has connected your instance and the GitHub App is installed on your repositories, open **Organization settings > Claude Ship** and enable Code Review for the GHES repositories. The configuration there is the same one used for github.com repositories, so anyone who has set it up for github.com will recognize it.